A sales coaching tool lists several backup models and shows managers an audit line: "tried model A, then B, then C." It builds the line from its configuration, and on conversations kept as message threads the line sometimes didn't match what ran. The retries come from server-side fallback, a beta on the Claude API and Claude Models on Google Cloud (Anthropic managed), enabled with `server-side-fallback-2026-07-01`. On a message thread, the API might skip a fallback model, so the list in `fallbacks` isn't a promise that each model gets a turn.

The response records what really happened. `usage.iterations` carries a `message` entry for each model that declined and a `fallback_message` entry when a fallback model ran, while the top-level `model` names the author of the returned message. The audit line should be built from those fields.